Tom handles procurement for a chain of bakeries and wants a first read on an equipment lease. He knows his company is the buyer and that signing is due next week, but he has no idea how strategically important the deal is considered.

The review-contract skill in the Legal Productivity Plugin (Anthropic's anthropics/knowledge-work-plugins repository) tells Claude to ask four things before reviewing. The first is which side the user is on: vendor/supplier, customer/buyer, licensor, licensee, partner or other. The second is the deadline, which affects how issues are prioritized. The third is any focus areas, such as "IP ownership is the key issue". The fourth is deal context, for example deal size, strategic importance or an existing relationship.

Tom's gap does not stop the review. With partial context, the skill has Claude proceed with what it has and note its assumptions.